Understanding financial context, improving collaboration between teams, speeding up content production and relying less on external agencies were the goals behind one trading company's adoption of Claude for Work. Those goals came from the conditions it faces: heavy financial regulation across several international markets, multilingual content that must be of high quality, and a need for quick responses to market shifts. The company, according to Anthropic's case study, is IG Group.